**When the bid recommendation leans on past jobs, I can see which ones it used, correct?**

Correct. The `customer-inquiry-intake` skill in Anthropic's Claude for Manufacturing plugin uses actual cost from closed work orders on comparable prior jobs, and it tells Claude to cite those specific work orders. Each citation should carry the work order's date, what made it comparable to the new request, and a note of how old it is. Age matters because prices move: as the skill's reference puts it, "a comparable from two years ago was priced in a different material market". Showing the age lets the estimator decide how much weight an older job deserves.